After the November 25, 2026 release of Claude Code (2.1.332), one alias selected different models on different clouds. Amazon Bedrock users continued to get Sonnet 4.5 from it, while users of Microsoft Foundry and Google Cloud's Agent Platform got Sonnet 5.5. That alias is `sonnet`. In the same release, Opus 5.5 became the model that Microsoft Foundry users reach through the `opus` alias.